`external_plugins/` is the directory in Anthropic's Claude for Legal repository (anthropics/claude-for-legal) that holds partner-built plugins. Each plugin there is built and maintained by its vendor. Installation goes through the Claude for Legal marketplace, the same way as for any other plugin, but the code, the connector and the support channel all belong to the vendor. One example is `cocounsel-legal`, built by Thomson Reuters.